# Decision guide: working with the anthropic-sdk-ruby repository

The right step for the Anthropic SDK for Ruby depends on the goal.

**If you want the documentation changed,** open an issue. The SDK's documentation lives at platform.claude.com/docs/en/api/sdks/ruby, and CONTRIBUTING.md names an issue as the way to suggest changes.

**If you want to preview documentation from the repository,** run this rake task:

```bash
$ bundle exec rake docs:preview [PORT=8808]
```

**If you want to change library code,** check where it sits. Most of the SDK is generated. A manual edit survives later generations, but it may produce merge conflicts with the generator's changes. Code in `lib/anthropic/helpers/` or `examples/` is never modified by the generator.

**If you want an application to use the repository's code directly,** there are two options. A Gemfile can install it through git:

```ruby
gem "anthropic", git: "https://github.com/anthropics/anthropic-sdk-ruby"
```

Alternatively, clone the repository and reference the local copy by path:

```bash
$ git clone -- 'https://github.com/anthropics/anthropic-sdk-ruby' '<path-to-repo>'
```

```ruby
gem "anthropic", path: "<path-to-repo>"
```

**If you plan to contribute your work,** note the license. Contributing to the repository means agreeing that your contributions are licensed under the Apache License, Version 2.0.